`type`, `key` and `hold_key` are the keyboard actions that Anthropic's claude-quickstarts `browser-use-demo` shares with computer use, the general desktop control capability. `type` types text at the cursor and requires text. `key` presses a key or a key combination and also requires text. `hold_key` holds a key down and requires both text and duration.